**If a summary from Claude says "I've added it to the tracker," is it supposed to have checked that first?**

Yes, that is what the instructions require. The stakeholder-summary skill, in the commercial-legal plugin of Anthropic's claude-for-legal repository, bars Claude from writing "I've added it to the tracker" until it has verified that the plugin's `renewal-tracker` skill was actually run for that contract. The rule also covers equivalent phrasings such as "it's in the tracker," "tracked," or "set a reminder." To verify, Claude looks in the outputs folder or the matter folder for a `renewal-tracker` output that names the counterparty or the agreement in question. Only with that output found may the summary claim the entry exists.